Among the plugins in the Claude marketplace on claude.com is one by Lex from SigmaStudioz that deals with trying a plan at a different scale before anyone commits to it. The list of what it includes has exactly one entry, a skill called what-if-the-scaler-built-this. The plugin that carries this skill appears under the title "What If the Scaler Built This."